**I figured workspace headers were only for service accounts. Mine is a personal key with organization scope, used from Rust. Am I exempt?**

No, the rule covers both kinds. If your Claude API key is a personal key or a service account key and it is scoped to the organization, set the workspace ID in the `anthropic-workspace-id` request header. The condition to look at is the key's organization scope.

The Anthropic Rust SDK, which is in beta, has a per-request option for selecting the workspace. Anthropic describes it under "Select a workspace" on the Developer API keys page. If you are reviewing how your Rust application authenticates more broadly, Workload Identity Federation is also among the authentication options, covered on the Authentication page.